**Using Amazon Bedrock, Google Vertex AI or Microsoft Foundry with the Claude Code Base Action**

Teams that want a GitHub Actions run of Claude Code to go through a cloud platform have three choices in the Claude Code Base Action: Amazon Bedrock, Google Vertex AI and Microsoft Foundry, all with OIDC authentication. Every platform has its own switch among the action's inputs, and every switch starts out as `'false'`. For Microsoft Foundry the input is `use_foundry`, for Google Vertex AI it is `use_vertex`, and for Amazon Bedrock it is `use_bedrock`.